A cloud environment in Claude Managed Agents can have limited network access while still allowing package managers and MCP servers. In Go, this is decided in the cloud config passed to `client.Beta.Environments.New`, where two boolean fields are both set to true. Those fields, `AllowPackageManagers` and `AllowMCPServers`, belong to the Anthropic Go SDK type `BetaLimitedNetworkParams`, selected through `OfLimited` in the `Networking` field of `BetaCloudConfigParams`:

```go
Networking: anthropic.BetaCloudConfigParamsNetworkingUnion{
    OfLimited: &anthropic.BetaLimitedNetworkParams{
        AllowPackageManagers: anthropic.Bool(true),
        AllowMCPServers:      anthropic.Bool(true),
    },
},
```